The DCF command of the financial-analysis plugin in Anthropic's anthropics/financial-services repository includes a validation step that runs once the discounted cash flow model is complete. It tells Claude to make four cross-checks. The first compares the EV/EBITDA implied by the DCF with the peer median, and the second does the same for the implied P/E. The third looks at terminal value as a percentage of enterprise value (EV). The fourth sets the growth embedded in the valuation against peer growth rates.